**Q: Did the main agent verify what `diagnostics` returned in the single-agent-loop-kit as-tool run?**

It could not check the conclusion against data. Step 4 of the runbook in anthropics/single-agent-loop-kit is the step for calling a subagent as a tool, and it asks that the main agent check the conclusion against data. In the 2026-10-09 as-tool run of the support-desk example, made with `KIT_MODEL=claude-opus-5`, the main agent was the router, and the router has no data tools. All it had to go on was the evidence list inside the `diagnostics` result. The run's README names this as one of the things the run does not show.